**Q: Target versions after running UI5 Modernization?**

Manifest version 2.0.0, with a minimum framework version of 1.136.0. The UI5 Modernization plugin, a toolkit on the claude.com plugin marketplace for modernizing SAPUI5 and OpenUI5 applications, gets a UI5 app to those versions through a structured workflow of five phases. The two numbers describe different things: 2.0.0 is the version of the app's manifest, while 1.136.0 is the minimum version of the UI5 framework for the upgraded app. The full workflow is started with the `/modernize-ui5-app` command.